Before looking for any setting that lets Claude work in the apps on your screen, make sure your desktop app is current. The address claude.com/download serves both for a fresh install and for an update. Having the newest Claude Desktop is step one for enabling computer use, the beta feature in Claude Cowork and Claude Code available to Pro, Max, and Ultra subscribers on macOS and Windows.